**I remember reading that OpenShell 0.1.2 stopped child processes from inheriting a parent's binary rule. Is that still accurate?**

No, that claim was withdrawn. An earlier version of ISSUES.md in Anthropic's claude-quickstarts openshell-policy project called the behavior resolved in NVIDIA OpenShell 0.1.2, and the project later said that this was a mistake in its test. The test ran `bash -c 'curl …'`, and bash execs a lone command rather than forking a child. The curl process replaced bash, so it had no bash ancestor and was denied. When curl really was a child of bash, as in `bash -c 'curl …; true'`, it was allowed. Binary rules still extend to child processes on 0.1.2, as they did on 0.0.116.